Sofia is adding error handling to a Claude Code mod for her release team. Her first draft saves every failed call for another attempt, and she wants a narrower test for failures caused by someone stopping Claude mid-turn.

The Claude Code mods API marks those cases with two strings, found in a call's result or error. When either appears, the mod should keep the call's arguments for a later retry:

- `the session was stopped and nobody has sent input since` means the call was refused.
- `was removed from the queue before it ran` means the prompt or command left the queue without running and was dropped, for example when the user stopped the turn.

Sofia matches with `includes` on the result's reason or the error's message, then retries from a `turn.complete` hook. For calls other than `$.prompt.submit` and `$.command.run`, this post-interruption handling requires Claude Code v2.1.304 or later.